The owner of a fabrication shop worries that an automated intake step might commit the company to bidding, or turn work away, without anyone looking.

The intake form in the claude-for-manufacturing plugin leaves that call to a person. Its required `bid_decision_state` field is `draft`, `confirmed` or `declined`, and it records whether a human has ruled on the inquiry. Chain 1, the plugin's RFQ-to-quote chain, gates on this field before the handoff.

The recommendation that the `customer-inquiry-intake` skill produces is always `draft`. Only an estimator moves it to `confirmed` or `declined`. A `bid` or `no_bid` recommendation on the owner's screen is therefore a proposal until one of the estimators rules on it.